**Inference profile ID and IAM role for a Bedrock agent**

An inference profile ID, such as `us.anthropic.claude-sonnet-5-5` in a US region, is the value that an agent's `model` field takes in Claude Managed Agents on Amazon Bedrock (beta). Its prefix, for example `us.`, `eu.` or `global.`, determines where the model runs, and it takes the place of the inference geo setting, which is unavailable on Amazon Bedrock. A new agent also needs an IAM role. You name that role in `execution_identity`, and the agent's sessions run as it unless a session names another role.